An error dashboard for a parts-catalog search assistant shows two different failures for the same repair shop: some requests come back with `user_profile_billing_not_authorized`, others with `401 authentication_error`. The on-call engineer suspects two separate bugs.

Both can trace back to one action. If someone removed a test user from the Linked billing app (a beta feature of Claude Platform), every connection that person approved ended. New requests that bill those organizations typically stop within about 10 seconds, refused with `user_profile_billing_not_authorized`. A request carrying the access token of an ended connection can receive `401 authentication_error` instead. The engineer should ask whether the shop's approver was just taken off the **Test users** list in the Claude Console, and have the error handling recognize either response as a possible sign of an ended connection.